Different kinds of customer requests can be served by different specialized conversations, with tools and system prompts particular to each. In a car insurance chatbot built on Claude, for instance, one conversation might generate quotes while another answers product questions. Getting a query to the right one means passing it through a separate intent classifier, at the price of one extra Claude call and possibly higher latency. The application organizes this path, from classifier to specialized conversation, as a decision tree.